**Questions a lab group might ask about AI Fluency for Scientists**

*Some of us have never used AI. Can we still take it?*
Yes. This Claude Academy course, which is in beta, assumes no AI experience. It is written for working life scientists, whether bench, computational or clinical. Lessons run 2 to 7 minutes, and the majority are exercises you perform in Claude.

*What ground does it cover?*
There are six parts. It opens with "Lay the groundwork" and "Give AI the context and goals it needs," continues through "Build good habits for working with AI" and "Learn to work agentically," and closes with "Find the edge of Claude's evolving capabilities" and "Set benchmarks for the progress that matters to you."

*What should happen before we give an AI our work?*
The course advises making a plan first. Decide how you will collaborate with the AI, and set rules for the data you feel comfortable sharing with it.

*Will we have anything to keep using afterward?*
Each learner builds a workspace where Claude already knows their research, an agent that finds the field's new papers and reports weekly, and a five-task benchmark for comparing a new model against their own work.

*Why build a benchmark when models come with public scores?*
Models are released often, and their public scores reveal little about a particular scientist's tasks. A personal benchmark is a repeatable measure of whether AI is improving at the things you care about, and it gives an answer within minutes of trying a new model. The course also asks you to decide in advance what you will do once a model does get better.